In a Claude Code Analytics API request, `starting_at` is a required UTC date in YYYY-MM-DD form:

```
https://api.anthropic.com/v1/organizations/usage_report/claude_code?starting_at=2025-09-08
```

The value `2025-09-08` stands for midnight UTC on September 8, 2025, and the response holds metrics for that single day only. All dates in this Admin API endpoint are UTC, including the `date` on each record, returned as an RFC 3339 timestamp such as `2025-09-08T00:00:00Z`.